Pulling images is one of the outbound connections that require a path apart from the tunnel stack's connections to Anthropic when an MCP tunnel in Claude Enterprise sits behind a forward proxy. Organizations with an IP allowlist must also add the proxy's egress address to it. The proxy has to permit the stack's connections to Anthropic, and you need its address. Those three arrangements are the network prerequisites for every install that uses a forward proxy.